`FDA-Clinical-Protocol-Template.md`, from Anthropic's clinical-trial-protocol skill, includes example text that makes the site investigator responsible for using continuous vigilance to identify and report protocol deviations. The deadline is a number of working days, shown as the placeholder `<specify number>`, counted from identification of the deviation or from the scheduled protocol-required activity. All deviations must be addressed in study source documents and reported to the Program Official of the specified NIH Institute or Center (IC) and to the specified Data Coordinating Center or sponsor.